**Q: How big is the end-to-end eval in the RAG cookbook, and how slow?**

The end-to-end evaluation in the Claude Cookbook guide "Retrieval augmented generation" (July 2, 2024) covers 100 questions. It prints a running accuracy along the way:

```
Processed 20/100 questions. Current Accuracy: 0.7000
```

Each question took roughly 5 to 6 seconds in the recorded run, where Claude 3 Haiku generated the answers and Claude 3.5 Sonnet served as the judge. Expect different absolute scores when you rerun it on current models. The evaluations mirror a production system and can take a while. A full run may also hit rate limits depending on your usage tier, so consider skipping the full end-to-end evaluation if you want to conserve tokens.